**Q: Azure shows me several similar-sounding roles, like Cognitive Services User, Cognitive Services OpenAI User and Foundry User. Which one do people need for the Claude Office add-in to reach Foundry without a key?**

A: Assign **Cognitive Services User**. The claude-for-msft-365-install plugin names it specifically for the keyless direct Foundry path, because it is the data-plane role for direct model inference. *Cognitive Services OpenAI User* is the wrong choice, since it covers OpenAI models only. *Foundry User* / *Azure AI User* is also wrong: it is the renamed role for the Foundry agent and project plane, which is a different data plane. Grant the correct role to each user on the Foundry resource under *Access control (IAM)* in the Azure Portal.